**`Init:Error` and `Init:CrashLoopBackOff` as passing results**

A status of `Init:Error` or `Init:CrashLoopBackOff`, together with a session that doesn't start, is the passing outcome when you deliberately stop Claude Code's self-hosted Agent Proxy, a public beta feature, and a new runner pod comes up. List the statuses with:

```bash
kubectl -n claude-runners get pods
```

Stopping the proxy can interrupt running sessions, so test last, with no other runner using it, and restart it when done. Those statuses appear because the first thing to fail in a new pod is its init container.